A manufacturing firm's tools team wants a review bot that pulls the files of each release of a maintenance-checklist plugin so an engineer can read what changed. Until now, authors have emailed their files around.

The Plugins API, available to Claude Enterprise organizations, has a plugin versions resource for this:

- `GET /v1/organizations/plugins/{plugin_id}/versions` lists the version history.
- `POST /v1/organizations/plugins/{plugin_id}/versions` uploads a new version.
- `GET /v1/organizations/plugins/{plugin_id}/versions/{version}` looks up a single version.
- `GET /v1/organizations/plugins/{plugin_id}/versions/{version}/content` downloads that version's files.

The bot lists the history, picks the versions to compare, and fetches each from the `/content` path. Those are all `GET` requests, so an Enterprise Admin API key with the `read:plugins` scope suffices. A build pipeline that uploads releases uses the `POST` endpoint with `write:plugins`.